**Can a member keep different instructions per organization?**

A person who belongs to two Claude Enterprise organizations has one set of saved instructions, because those settings live at the account level. Asking about that person through either organization yields identical text. Two settings are involved: **Instructions for Claude** in claude.ai and **Global instructions** in Cowork. The Claude Compliance API's beta user preferences endpoint, limited to Enterprise organizations, reports the first as `conversation_preferences` and the second as `cowork_global_instructions`.